**The ppt-template-creator code compares a placeholder's type to 7. I take it 7 means the OBJECT placeholder?**

Correct. The ppt-template-creator skill, from Anthropic's anthropics/financial-services repository, refers to python-pptx placeholder types by number: TITLE is 1, BODY is 2 and OBJECT is 7. The check for 7 is how it finds the true content start, meaning the vertical position at which slide content should begin:

```python
for idx, layout in enumerate(prs.slide_layouts):
    for ph in layout.placeholders:
        try:
            if ph.placeholder_format.type == 7:  # OBJECT type
                top = ph.top / 914400
                print(f"Layout [{idx}] {layout.name}: OBJECT starts at y={top:.2f}\"")
        except:
            pass
```

The other two numbers appear in the generated skill's Placeholder Mapping table, written as "TITLE (1)" and "BODY (2)".